Batch actions in Claude's computer use toolset (`computer_toolset_20260801`) affect where human confirmation belongs. A batch is several `tool_use` blocks returned in a single response, and it can complete a multistep action within one turn. An application that asks a person to approve consequential actions should make that check before each individual block runs.